# Design note: what "no" means for different Claude Code hooks

A team designing a gate around tool calls in Claude Code needs to know how each hook expresses a refusal and what follows from it. Three behaviors shape the design.

## Timing limits what a refusal can do

`PreToolUse` hooks can deny a tool call. `PostToolUse` hooks come too late for that: the tool has finished executing, so the hook has no way to undo the action.

## An HTTP endpoint refuses with a successful response

An HTTP hook (`type: "http"`) POSTs the event to an endpoint, and Claude Code examines both the status and the body of the reply.

| Endpoint outcome | Result |
| :- | :- |
| 2xx with the appropriate `hookSpecificOutput` fields | The tool call is blocked. |
| Any other status, or a failed request | Claude Code reports a non-blocking error and the action continues, unless the hook is one whose failure blocks the action. |

A gate that should hold while its server is down needs `onFailure: "block"` on the hook, which makes a failed endpoint block the action.

## An agent hook refuses and the turn goes on

An agent hook (`type: "agent"`, experimental) uses a subagent to verify a condition. When it returns `ok: false`, Claude Code applies the handling of a prompt hook that has `continueOnBlock: true` on that event. That setting passes the `reason` back to Claude, so on `PreToolUse` and `PostToolUse` the turn carries on. Agent hooks have no `continueOnBlock` field with which to change this.